`{HORIZON}` is a placeholder in the plan brief of the math-proof plugin's siege skill that warns the judge about the end of the run. It is empty through round MAX_ROUNDS−2. At round MAX_ROUNDS−1 it reads " So at most one further round can run after this one." At round MAX_ROUNDS it reads " So this is the final round: whatever its queries return goes straight to the proof-writing steps, with no further round to act on it." Both texts begin with a leading space.